After a safety classifier flags one of your requests, Claude Code can either move to the fallback model and carry on, or stop and let you pick between switching and rewriting the prompt. The first behavior is `switchModelsOnFlag` set to `true`; the second is `false`. Pausing depends on an interactive session. In a `-p` run, or anywhere else a dialog cannot appear, the `false` value turns the flagged request into an error.

```json
{
  "switchModelsOnFlag": true
}
```